**Shape of a `cost_report` response**

A response from `cost_report`, the Cost API endpoint of Anthropic's Admin API, contains a `data` list. Each item is a time bucket covering one day, with a `starting_at` timestamp and a `results` list. The Claude Cookbook's Python example takes the date from the first ten characters of `starting_at` and sums `amount` over all of the bucket's results to get that day's cost, in minor units. Below, `response` is the parsed JSON:

```python
for bucket in response["data"]:
    date = bucket["starting_at"][:10]
    bucket_cost = 0
    for result in bucket["results"]:
        bucket_cost += float(result.get("amount", 0))
```